`error.name` and `agent.query_phase` are the failure attributes on `agent.query`, the root span that Office agents (the Claude add-in for Microsoft Office) send to a custom OpenTelemetry collector once per user turn. `error.name` gives the exception class name, and `agent.query_phase` gives the phase at which the query failed. Both are present when the turn fails.